**Our CI job runs `claude mcp add` with `--client-secret`, and nobody is there to type the secret at the prompt. How do we get around that?**

Provide the secret in the `MCP_CLIENT_SECRET` environment variable, and Claude Code skips the interactive prompt. Keep the `--client-secret` flag in the command:

```bash
MCP_CLIENT_SECRET=your-secret claude mcp add --transport http \
  --client-id your-client-id --client-secret --callback-port 8080 \
  my-server https://mcp.example.com/mcp
```

The variable matters only while the MCP server is being added. When you later authenticate with `claude mcp login` or from `/mcp`, Claude Code uses the secret it stored and doesn't read `MCP_CLIENT_SECRET`. The OAuth flags in this command apply to HTTP and SSE transports only.